**Adding instructions in the middle of a Claude conversation**

A system or developer message placed after several turns doesn't stay there when OpenAI SDK code is pointed at the Claude API. Anthropic's OpenAI SDK compatibility layer lifts every such message out of its position and joins it with the others in the top-level `system` field, a behavior called hoisting. For instructions that must arrive at a particular point in the exchange, the native Claude API provides mid-conversation system messages.